Monitoring that watches only for failed requests will not notice advisor problems on the Claude API. With the advisor tool (beta), an executor model consults an advisor model mid-generation, and when that consultation fails, the request as a whole still succeeds. The executor sees the error and keeps working with no further advice. To detect the failure, scan the response content for an `advisor_tool_result` block and inspect its `content`, which holds an `error_code` and has this type:

```json
{
  "type": "advisor_tool_result_error",
  "error_code": "unavailable"
}
```